A two-person infrastructure team at an online furniture shop is connecting its order-lookup MCP server to claude.ai. Neither has run a certificate authority (CA), and both would prefer not to make certificates by hand.

In a Claude Enterprise MCP tunnel, the stack's proxy, `mcp-proxy`, needs a server certificate issued by a CA that the tunnel trusts. The stack's setup component can do this work: it creates the CA and the server certificate, then adds the CA to the tunnel through the tunnel certificate API, which is in beta. It uses a setup token that an Owner creates in claude.ai.

The team therefore tells the Owner that it needs a setup token. The trade-off is that the CA key is in the deployment. This route is unavailable with `kubectl apply` or Kustomize, or when several clusters share one CA.